**The variable is `HTTPS_PROXY`, so the URL should begin with `https://`, right?**

*Configuring a Claude Enterprise MCP tunnel to go out through our forward proxy.*

Despite the variable's name, the address begins with `http://`. Give it to both the setup component and the tunnel client in `HTTPS_PROXY`. As an environment entry in `docker-compose.yaml`, it looks like this:

```yaml
HTTPS_PROXY: http://proxy.example.corp:3128
```

Leave `HTTP_PROXY` unset. You can also skip `NO_PROXY`: the forward proxy carries only the stack's connections to Anthropic, so no exclusion list is needed.